**My chat app lets people fire off two messages in a row before the bot answers. Do I have to stitch them together myself so that the roles strictly alternate for the Claude API?**

No, you can leave them as separate entries. Claude models are trained to operate on alternating `user` and `assistant` conversational turns, but when the `messages` parameter of a request contains consecutive turns from the same role, they are combined into a single turn. That holds for back-to-back `user` turns and for back-to-back `assistant` turns.

```json
[
  {"role": "user", "content": "Hello there."},
  {"role": "user", "content": "Can you explain LLMs in plain English?"}
]
```

These two entries become one `user` turn. The Token Count endpoint, `POST /v1/messages/count_tokens`, takes a `messages` parameter that follows this rule.